**Do I still rescale after switching to a high-resolution-tier Claude model?**

*All our scans are 1075×1520, and the code multiplies coordinates up from 924×1307. Should that step stay?*

Drop it for those scans. A 1075×1520 image costs 2,145 visual tokens (39 × 55 patches of 28 pixels), which fits inside the high-resolution tier's 4,784-token budget, and both sides are under its 2,576 px edge limit. The model doesn't resize the scan, so the coordinates it returns map directly onto your original. Leaving the multiplication in would inflate every box.

The 924×1307 figure belongs to the standard tier, where 2,145 tokens exceeds the 1,568 budget. If you run models from both tiers, derive the scale from each tier's limits instead of fixing one factor.